**Where Claude Code skills come from**

Feature planning is served by the feature-dev skill from the plugin of the same name, and React, Vue or Angular work by frontend-design, whose plugin also shares its name. For Git commits there is commit, from commit-commands; for automation rules, writing-rules, from hookify; and for building plugins, skill-development, from plugin-dev. A skill that a user creates goes in this path:

```
.claude/skills/<name>/SKILL.md
```

The `claude-automation-recommender` skill, in the claude-code-setup plugin of anthropics/claude-plugins-official, gives this list.